Switching organizations in Linked billing (Claude Platform OAuth, beta) means unlinking a customer and linking them again, so that a different Claude organization of theirs is billed. The unlink comes first because, until it happens, the approval page offers only the organization that's already linked. You can skip it if the customer has already unlinked your app on their Linked platforms page. Then send them to approve again with the same user profile and scope, and have the approver approve for the other organization.